While adding a reply schema to a crossword-clue generator, a developer gets curious. The request now carries both a prompt and a schema, and he assumes the platform treats the two alike once the call ends.

They are treated differently. Structured outputs have qualified eligibility for Zero Data Retention (ZDR), and restrictions apply to Covered Models. Prompts and Claude's outputs are not stored. The JSON schema is the only thing cached, for up to 24 hours since it was last used, so the period is counted from the most recent use.

For the generator, this means the clue prompts and the generated clues are not stored, while the schema sent in `output_config.format` is cached. If he later sets `strict: true` on a tool, the same terms cover it, because strict tool use relies on the same grammar pipeline.